After lunch with a restaurant owner, an advisor uploads the man's statements straight into Claude Cowork rather than having them searched for, and later wonders whether the man is already in the firm's contact records. The prospect-intake skill in Anthropic's Claude for Financial Advisors plugin covers this path. Step 1 offers a choice between searching connected tools and uploading files. If the advisor chose to upload, Step 5, the CRM step, has Claude begin by looking for a CRM's tools. Where one is connected, Claude is to search it for the prospect and confirm the match, as the search path of Step 1 does. When there are two CRMs, it also asks which one is the book of record. That search and that contact then serve as the basis for the filing plan, which the advisor must approve before anything is written.